Overlapping elements, overflowing text, alignment issues, low-contrast text and badly sized logos on a generated deal flow slide are caught by converting the PowerPoint to PDF and then to a JPEG for inspection:

```bash
python /mnt/skills/public/pptx/scripts/office/soffice.py --headless --convert-to pdf deal-flow-digest.pptx
pdftoppm -jpeg -r 200 deal-flow-digest.pdf slide
```

Before that, `python -m markitdown deal-flow-digest.pptx` is run to check text, numbers, company names, valuations and deal links. Afterward, each Capital IQ URL is checked for the correct transaction ID, and the work is not finished until one or more fix-and-verify cycles are complete. Together these four checks make up the QA step of funding-digest, a skill in the partner-built S&P Global plugin hosted in anthropics/financial-services.